**Q: What data do I get about a message inside a listener handler in the email-agent demo (claude-agent-sdk-demos)? Is the date a Date object?**

The date is a string, not a `Date`. In Anthropic's email-agent demo, handlers for events such as `email_received` are passed an `Email` object, whose TypeScript type is:

```typescript
export interface Email {
  messageId: string;
  from: string;
  to: string;
  subject: string;
  body: string;
  date: string;
  isRead: boolean;
  hasAttachments: boolean;
  labels?: string[];
}
```

Six fields are strings: `messageId`, `from`, `to`, `subject`, `body` and `date`. Two are booleans: `isRead` and `hasAttachments`. The `labels` array of strings is optional, so check that it exists before you read from it.